**Briefing: JetBrains and Claude in Amazon Bedrock**

**The customer.** JetBrains is a medium-sized software company based in Europe and a leader in integrated development environments (IDEs). Anthropic's customer case study reports that JetBrains uses Claude in Amazon Bedrock for its AI-enhanced development tools, among them Junie, its AI coding agent.

**The decision.** JetBrains evaluated multiple AI models before choosing Claude in Amazon Bedrock. Two considerations carried the choice. One was Claude's performance in code-related tasks. The other was Amazon Bedrock itself, the fully managed service from Amazon Web Services (AWS). Its Converse API has minimal customization requirements, which created substantial development efficiencies for JetBrains.

**The reported results.** All three headline numbers come from JetBrains' internal benchmarks, in which Claude was compared with a popular frontier LLM. The case study names neither that model nor the Claude model version tested.

- Documentation generation was 19% better. The measure was chrF score, which evaluates text similarity and quality.
- User-driven refactoring success increased by 59%. Success here meant the ratio of syntactically correct code generated.
- Task completion success was 53%+. According to the case study, that result placed it among top-tier AI coding agents.

**How to cite the numbers.** Each figure rests on a different measure: chrF score for documentation, syntactic correctness for refactoring, and completed tasks for the third. The 19% and 59% figures are improvements over the comparison model, while 53%+ is a success rate. All three should be attributed to JetBrains' internal benchmarks.